**Does "Building with the Claude API" on Claude Academy cover the client side of MCP, or just tools? I need resources and prompts as well.**

The course's "Model Context Protocol" (MCP) module covers all of those. For the client side, there are lessons on MCP clients and on implementing a client. For tools, it has defining tools with MCP and the server inspector. Resources are split into defining resources and accessing resources, and prompts into defining prompts and using prompts in the client. The module also includes an MCP introduction and a project setup lesson, and it finishes with a quiz on Model Context Protocol.